**Q: How do I track findings being dismissed or reopened in Claude Code Security, and can I see why something was dismissed?**

Use the `claude_code_security_vulnerability_updated` activity from the Compliance API, `GET /v1/compliance/activities`. It records that a vulnerability finding was dismissed, restored, marked fixed, or reopened, and it carries a `scan_id`. The `action` field is one of `"dismissed"`, `"fixed"`, `"restored"`, `"unfixed"` or `"unspecified"`. No `"reopened"` value exists, so a filter on that word matches nothing.

For the reason, read `dismissal_reason`, an optional, nullable string that holds the categorized dismissal reason. It is only set when the finding was dismissed, so events with an action such as `"fixed"` or `"restored"` don't have one.